A technical writer has inherited a sprawling documentation site. Before she reorganizes it, she needs a list of every address on the site and a copy of the pages saved on her own machine.

Two skills in the Tavily plugin for Claude Code match these needs. The map skill discovers all URLs on a site, and the plugin's listing gives the prompt "map all the URLs on example.com" as an example. The crawl skill goes through entire websites and saves them as local markdown files, prompted with something like "crawl the docs at docs.example.com and save them locally". The listing also names semantic content filtering, that is, filtering by meaning, as a feature available for crawls. To invoke the skills directly she types `/tavily-map` or `/tavily-crawl`.